An on-call engineer clears the same warnings from her team's alert channel every week, and they keep coming back. She asks whether an AI agent could reduce the number of alerts or would only help her close them faster.

Anthropic's case study of Carvana, the online car retailer, reports a reduction. In Carvana's retail science Slack channel, alert volume declined 56% with Claude Tag, an AI agent that monitors Slack channels and begins investigating production alerts automatically. The case study attributes the drop to Claude Tag helping teams address recurring root causes rather than repeatedly clearing the same alerts. On that team, Claude Tag works out who owns the broken code, tags them, and posts a root-cause write-up in the team's fixed format. Engineers can then ask it to open the pull request in the same thread.